**Who builds the workflows when Claude is deployed org-wide?**

Admins, AI CoE leaders, transformation teams and department leads are responsible for making Claude work across an organization, but they don't build every workflow themselves. Their job is to set strategy, choose the right people and enable them. The building happens inside teams, through power users and through keen adopters who join any pilot, try out workflows, give workshop demos, look after plugins and bring their departments along. Those adopters are called champions.